The Planday integration for Claude, listed as early access in the Claude marketplace, provides 12 tools for working with a Planday account. In alphabetical order they are `approve_shift_swap`, `assign_shift`, `create_draft_shift`, `get_working_time_rule`, `list_absence_accounts`, `list_absence_policies`, `list_departments`, `list_employees`, `list_shifts`, `list_working_time_rules`, `profile` and `publish_draft_shifts`. The integration as a whole manages scheduling, shifts and team absences through conversation.